Priya writes a weekly markets newsletter that jumps between tokens, tech shares and commodities. Before installing anything new, she wanted to know whether one tool could cover her whole beat or only the coins.

Coinversa Pulse, a plugin in the Claude marketplace, answers that in its listing. It says the plugin covers Bitcoin, Ethereum, Solana and hundreds of crypto markets, and adds stocks, naming the S&P 500, Tesla, Nvidia and Apple, plus gold and oil. One condition matters for her copy: every one of these markets is covered as traded on Hyperliquid. A figure that Priya pulls about Nvidia or gold through Coinversa Pulse describes Hyperliquid trading, so she labels it that way when she publishes.